**The Kemory Plugin: Purpose and Contents**

The Kemory Plugin, listed on the Claude marketplace, provides persistent cross-session memory via Kemory, meaning memory that lasts from one session to the next. Its marketplace listing describes three ingredients: hooks that keep recall quality improving, a skill for using memory well, and session capture. Session capture is opt-in, so it is something the user chooses to turn on.

Four kinds of parts come in the package. One is a component named Kemory, which runs on the user's own computer. Two skills are included as well, one called `kemory` and the other `kemory-setup`. The plugin also supplies a pair of commands, `/login` and `/status`.

Hooks make up the fourth group. A hook is a piece of the plugin that runs when a particular event occurs, and the Kemory Plugin has six of them. They can be sorted into three pairs by the kind of event involved. PreToolUse and PostToolUse surround a tool call: the first runs before the call and the second runs after it. SessionStart and SessionEnd mark the edges of a session, running when it starts and when it ends. The remaining two belong to the exchange between the user and Claude: UserPromptSubmit runs when a prompt is submitted, and Stop runs when Claude finishes responding.

Counted together, the Kemory Plugin consists of one component that runs locally, two skills, two commands and six hooks.